On Amazon Bedrock (bedrock-runtime), the browser use tool's model list for the Messages API has 13 entries. They are Claude Fable 5.2, 5.1, and 5; Claude Mythos 5.2 and 5.1; Claude Opus 5.6, 5.5, 5, and 4.8; Claude Sonnet 5.6, 5.5, and 5; and Claude Haiku 5.5. With the tool, these models can read and interact with webpages in a browser your application runs. Claude Mythos 5 is not among the entries.